Claude Tag's scheduled work can be listed or cancelled after it has been set up. A recurring metrics report is one example of such work: a single Slack message to `@Claude` might schedule a chart of yesterday's key metrics for every morning at 8. The team can later view what is scheduled or cancel it as part of managing standing work.